**How do I keep Claude's streamed reasoning summary apart from the answer text?**

*I turned on summarized thinking (`"display": "summarized"`) with the Claude API Python SDK. I figured every chunk would have `delta.text` and I'd need to parse out the reasoning myself. Is that right?*

No parsing is needed, because the two kinds of content come in different delta types. A `content_block_delta` event holds a `thinking_delta` for the summary, with its content in `delta.thinking`, or a `text_delta` for the answer, with its content in `delta.text`. Inside your loop over the events from `client.messages.stream(...)`, branch on `delta.type`:

```python
if event.type == "content_block_delta":
    delta = event.delta
    match delta.type:
        case "thinking_delta":
            print(delta.thinking, end="", flush=True)
        case "text_delta":
            print(delta.text, end="", flush=True)
```

Each branch can write to its own part of your interface.